**Q: My app's Claude replies all sound like a generic assistant. Is there a way to change the personality without rewriting every user message?**

Yes. In the Claude API, the tool for this is a system prompt, a set of instructions that customizes how Claude responds to whatever the user types. It lets you shape three things in particular: Claude's tone, its style, and its approach to the task, so the replies fit your specific use case and stop sounding generic.

Take a math tutoring app. A system prompt there can say that Claude is a patient tutor who guides students step by step and doesn't answer directly. The user's messages stay exactly as they are, and the system prompt steers how Claude handles them.